**Q: Will the teacher guide label which wrong answers came from looked-up data, or warn me when a lookup came back empty?**

Neither. Anthropic's k12-check-for-understanding skill bars provenance talk from both the student and teacher files. A distractor row (a row for a wrong answer choice) carries no `KG` or `Training` badge, tables have no Source column, and the meta block and callouts carry no badge. A note that a lookup returned nothing is also excluded.

Retrieved data still shapes every row, but the file does not narrate that. The skill treats an empty progression result as a fact about the retrieval, not about the mathematics. In that situation the guide states the prerequisite and next-step routing it does have and says nothing about the rest.